**Q: I figured any Claude model on our Bedrock account would work in Claude for Outlook, but messages keep failing. Is there a model requirement?**

Yes. On third-party platforms (Amazon Bedrock, Google Cloud Vertex AI, Microsoft Foundry, or an LLM gateway), Claude for Outlook supports Claude Opus 4.7 and later and Claude Sonnet 5 and later. Earlier model generations are not available on the Outlook surface. Check two things on your connection: that it offers one of the supported models, and that it offers the model under an ID that Outlook accepts. If it doesn't, messages in Outlook can fail.